**So cell type labels only come out of `map_query_to_reference` if my reference is a scANVI model?**

Correct. In the scArches guide of the scvi-tools skill in Anthropic's bio-research plugin, the function adds prediction columns only when `model_type` is "scanvi", the model type trained with labels:

```python
if model_type == "scanvi":
    adata_query.obs["predicted_cell_type"] = query_model.predict()
    soft = query_model.predict(soft=True)
    adata_query.obs["prediction_confidence"] = soft.max(axis=1)
    adata_query.obs["confident"] = adata_query.obs["prediction_confidence"] >= confidence_threshold
```

`predicted_cell_type` holds the label from `predict()`. `prediction_confidence` is each cell's highest probability from `predict(soft=True)`. `confident` is a boolean that is true when confidence is at or above `confidence_threshold`, 0.5 by default, so a cell exactly at the threshold counts as confident.